Repeated failures when uploading through Claude Platform's Plugins API call for a stopping point, since a repeated upload can store the same files twice and a single version cannot be deleted. Space your resends with backoff waits, and set your own limit for when to give up. At that limit, send no more uploads and take the problem to support. The identifier to give them is the `request_id`.